A custom tool, such as a `lookup_order` tool your application executes for a Claude Managed Agents (beta) agent, starts with the `always_allow` permission policy. Under that default, each call goes to your application unchecked. Change the policy to `auto`, or to `always_ask` if the tool's effects cannot be undone or if relayed end-user text alone should not cause it to run. Since execution happens in your application, your code has to run only those calls that were allowed.